Customers of a bike-repair shop message a Claude-powered assistant about squeaky brakes and slipping gears, often over several turns. The Go developer keeps a spreadsheet pairing request times with chat threads in order to tell which traced call belonged to which chat.

OpenTelemetry support in the Anthropic Go SDK includes a conversation ID that can be attached to a single call. `option.WithOpenTelemetryConversationID` is passed as a request option, placed after the params:

```go
message, err := client.Messages.New(ctx, params, option.WithOpenTelemetryConversationID("conv_42"))
```

Used this way, the ID `"conv_42"` applies to that one `client.Messages.New` call. The shop's backend passes a chat's ID on each request it makes for that chat, and a different chat's request carries a different string, all through the same client. A tracer provider, the object that creates spans, has to be registered before the first call that should be traced.